# The `tools` parameter

`tools` is the optional Claude API parameter that defines the tools a model may use, and the beta `POST /v1/messages/count_tokens` endpoint accepts it. Tools come in two types: client tools and server tools. With a client tool, the model may return a `tool_use` content block. The developer runs the tool using the input that the model generated and can optionally return the result in a `tool_result` content block. Each server tool, such as the web search tool, has its own behavior.

```json
[
  {
    "type": "tool_use",
    "id": "toolu_01D7FLrfh4GYq7yT1ULFeyMV",
    "name": "get_stock_price",
    "input": { "ticker": "^GSPC" }
  }
]
```